A community college runs evening courses through its own portal, with Zoom meetings embedded in it. The portal's maintainer needs instructors to enter as the person running the class and students to enter as ordinary attendees.

The Zoom Meeting SDK handles this with the `role` claim, one of the fields in the JWT (JSON Web Token) signature that authenticates each person joining. The Meeting SDK authorization reference in the Zoom plugin, found in Anthropic's knowledge-work-plugins repository, gives two values. A `role` of 0 means Participant, who joins as an attendee. A `role` of 1 means Host, who joins as host.

The host value carries a condition: joining as host requires the host key or being the meeting owner. The maintainer signs student tokens with 0 and instructor tokens with 1, and confirms that each instructor owns the meeting or has its host key.